For a client request or a sector initiation, the Market Researcher plugin in the Claude marketplace offers a component that writes a comprehensive landscape report on an industry or sector. Market dynamics, competitive positioning, key players and thematic trends are the subjects that such a report covers. The component that creates it is called sector-overview.